An operations lead at a travel company has stacked several filters in front of her agents. The order in which they run lives in a comment at the top of a script, and some filters come from her team while others come from outside. Before investing in a redesign, she wants to know whether a standard will address such questions.

The specification work of the Model Context Protocol (MCP) Interceptors Working Group includes them. Under its charter of 2026-04-21, the group defines interceptors, meaning validators that return pass/fail decisions and mutators that transform payloads, along with lifecycle event hooks. Three further topics are in scope: a trust-boundary-aware execution model, priority-based chain ordering, and audit mode semantics. Her script comment is the home-made counterpart of chain ordering. These topics were still work to be specified, with SEP-1763 in Draft on that date.